Before her photography studio adopts a new bookkeeping add-on, Noor likes to read exactly what it exposes. Her two concerns are whether it can work with the accounts in her books and whether it can handle attached files such as receipts.

The Intuit QuickBooks Plugin for Claude publishes its tools on its claude.com listing, and two groups match her concerns. The account tools are:

```
accounts_balances
accounts_create
accounts_get
accounts_search
accounts_update
```

The attachment tools are:

```
attachments_delete
attachments_search
attachments_upload
```

That is five tools prefixed `accounts_` and three prefixed `attachments_`. Going by the names, the account group covers balances, creating, getting, searching and updating, while the attachment group covers deleting, searching and uploading.